In a test of a freight-quoting tool, the customer's finance lead approves the app, her browser lands back on the tool, and the developer marks the account "linked." One step is still missing.

In Linked billing, a beta feature of Claude Platform OAuth, `auth.claude.com` redirects the browser back after approval with a one-time code, and the browser delivers that code to the product's back end. The back end has to send the code to `auth.claude.com` in the code exchange. It receives two things in return: the ID of the connection (the tie between the customer's Claude organization and the app) and OAuth tokens.

After that exchange, Anthropic can bill the customer's organization for requests the back end makes for that customer. Endpoints and parameters can change during the beta, which might not be suitable for production use.